Pyvar Portfolio Analytics is a plugin in the Claude marketplace, where it is filed under two categories, Finance and Finances. Its listing advertises 50 portfolio-analytics functions and sums them up in one line: "50 functions: Markowitz/BL/risk-parity, Sharpe/Sortino, Brinson, FF5, PCA, HMM, ESG". An "Add to Claude" link on the listing is the way offered to add the plugin.